Each stage of a Claude Platform OAuth integration (beta) maps to an RFC, six in total. Authenticating the app with a JWT falls under RFC 7523. Pushing authorization parameters from the back end falls under RFC 9126, and the `S256` PKCE requirement under RFC 7636. The `iss` parameter on redirects comes from RFC 9207. The authorization code flow, the token endpoint, and error responses follow OAuth 2.0, RFC 6749. Revoking tokens follows RFC 7009.